The `ant` CLI must be signed in as an Organization Admin of an Anthropic organization before a company applies to be an Enterprise Frontier Safeguards (EFS) platform on Amazon Bedrock. A platform serves Claude to its own customers through Bedrock, and EFS keeps retained prompts and responses in customer-controlled storage. The company also needs permission to apply as a platform, and that permission comes from two places: its Anthropic account team and its AWS account team.